**Looking up one API key in a Claude Platform organization**

When a script holds the ID of an API key and needs details about it, the lookup is a single request that names that ID. Two conditions apply: the caller needs an Admin API key, and the secret value of the key being looked up is never sent back. The endpoint that does this, for keys in your own organization, is the Admin API's Retrieve API Key.